**Delete External Storage on `draining` storage**

Delete External Storage, a beta organization endpoint of the Claude API, returns HTTP 400 when the target storage is `draining`. That 400 doesn't prove that nothing happened: the request may have started a removal that can't be undone. The way to find out is to get the storage and read `status.removal_started`. If the field is true, the removal is underway, and sending the delete again later finishes it.